**I'd like to stay on Opus 5.5 and not get moved when something newer ships. How do I pin a version in Claude Code?**

Save the full model ID. In the Claude Code terminal, run:

```text
/model claude-opus-5-5
```

Typing `/model <name>` directly in an interactive session switches the model and saves it as your default for new sessions. Saving the full ID keeps a newer model from replacing your pick. An alias such as `opus` selects a model without an exact version number, and on the Anthropic API it gives you Opus 5.6.

Other settings can still take priority over the saved ID in a new session, including project or managed settings, `ANTHROPIC_MODEL` in your shell, and an organization default.